**`2/2` on each pod**

A value of `2/2` in the `READY` column, for each pod without exception, is part of what a Helm install of a Claude Enterprise MCP tunnel must show when it is verified behind a forward proxy. Good log output does not cover this: with three pods listed and only two at `2/2`, the output differs from what is expected even when the `relay authenticated` lines name your routes. The value comes from this pod listing, where `mcp-tunnel` is replaced if your install has another install name:

```bash
kubectl -n mcp-tunnel get pods -l app.kubernetes.io/component=gateway
```